**Questions and answers on etoro's experience with Claude**

These answers draw on Anthropic's customer case study of etoro, the social trading and investing platform that rebuilt its apps, agents and brand with Claude in 2026.

*What did etoro's CEO say he valued in Claude?*
Yoni Assia, etoro's founder and CEO, pointed to judgment. "We feel Claude has the best taste and decision-making capabilities," he said. etoro's team had selected Claude Opus 4.6 and Claude Opus 4.8, used through Claude Code, to write most of the new mobile app.

*How quickly did an etoro agent respond to a request for something new?*
In one case, a team asked for a capability that did not yet exist, and the agent shipped it that same day. etoro's internal agents, more than 20 of them, are built on Claude Code.

*Did automated monitoring find anything that users had not?*
It did. The first automated monitoring sweep flagged 25 hidden issues, and it did so before any user had noticed them.

*What should an engineer do who believes a codebase is too old or too regulated?*
Assia's advice was to start small. "Start with one real bottleneck," he explained. "Give Claude the relevant context, ask it to map the system, propose changes and write tests, then let engineers review, approve and own the result."

*Does etoro treat Claude's output as always correct?*
No. Assia acknowledged that Claude is "sometimes confidently wrong about our own conventions," and etoro relies on tests, code review and staged rollouts to catch those slips before they ship.